**`SKILL.md` generation by Claude**

`SKILL.md` is the main file of an Agent Skill, with frontmatter and body content, and Claude can generate it on request. Claude models handle the Skill format and structure natively, so neither a special system prompt nor a "writing skills" skill is required. A plain request is enough, for example: "Create a Skill that captures this BigQuery analysis pattern we just used. Include the table schemas, naming conventions, and the rule about filtering test accounts."